Ending a session for everyone is limited to the host in the Zoom Video SDK for Web, whereas simply leaving lets the remaining participants carry on. The Zoom plugin's video-sdk/web skill handles both cases with one awaited method on the client. Passing `true` closes the session for all, and omitting the argument takes out just the caller. That method is `client.leave()`.

```javascript
await client.leave(true);  // host only: ends the session for all
await client.leave();      // others stay
```